**Q: A teammate says we only need to swap the model name to go from an older Claude model to Claude 4.6. We have thinking turned on. Is he right?**

He's missing a step. The thinking configuration should change along with the model name. On Claude 4.6 and later models, replace extended thinking, the earlier mode that uses `budget_tokens`, with adaptive thinking. After the switch, effort is what you adjust when you want Claude to think more or less deeply. Making the change now also prepares you for the next upgrade, because Claude 4.7 and later models reject `budget_tokens` with a 400 error.